Adding an exhibitor to a Zoom event, changing its details or removing it goes through three Zoom Events APIs: Create an exhibitor, Update exhibitor for an event, and Delete an exhibitor. The Zoom plugin in anthropics/knowledge-work-plugins lists all three, in its file `classic-scopes.md`, under two classic OAuth scopes for viewing and managing exhibitor information: the plain `zoom_events_exhibitors:write` and its `:admin` form, `zoom_events_exhibitors:write:admin`.